Subtotal: For Brands, a Claude marketplace plugin for the verified retail purchases that customers share with a brand, includes a tool named `ask`. Among its other tools are ten whose names begin with `get_`: `get_account`, `get_connection`, `get_connection_activity`, `get_data_model`, `get_flow`, `get_metric`, `get_product`, `get_purchase`, `get_retailers` and `get_usage`. It also includes `list_connection_purchases`, `list_connections`, `list_flow_actions` and `list_flow_activity`.